**Updating handlers and errors when moving off SDK v1**

A handler written for v1 of the MCP (Model Context Protocol) TypeScript SDK gets its signal and auth information from an `extra` object and uses v1 error names. Translating it to v2 takes four substitutions, which the SDK v2 guide in Anthropic's mcp-builder skill spells out:

| v1 | v2 |
|---|---|
| `extra.signal` | `ctx.mcpReq.signal` |
| `extra.authInfo` | `ctx.http?.authInfo` |
| `McpError` | `ProtocolError` |
| `ErrorCode` | `ProtocolErrorCode` |

After the change, both handler values are reached through `ctx`, and both error names begin with `Protocol`.